An IT administrator at a staffing agency has been asked by the sales team to approve an add-on for Claude that handles contracts and signatures. Before agreeing, he wants to know what it is made of and whether the connection to the document service is the vendor's own.

The Claude marketplace listing for the PandaDoc plugin describes two parts. One is the official PandaDoc MCP server. The other is a set of ready-made skills, which are prepared capabilities for particular jobs. The listing names the areas those skills cover: NDAs, quotes, approvals, follow-ups, renewals and contract registers.

In the listing's words, the plugin is the "Official PandaDoc MCP server plus ready-made skills for NDAs, quotes, approvals, follow-ups, renewals and contract registers." The administrator can check this description at claude.com/marketplace/plugins/pandadoc.